The Anthropic SDK for Rust, which gives Rust applications access to the Claude API, lists a short set of prerequisites for people who develop it. Contributors need Rust 1.94.1 or later and a C compiler. Linux adds two more requirements, pkg-config and the OpenSSL headers. On Debian and Ubuntu these come from the packages named `pkg-config` and `libssl-dev`.